**Q: I've maintained CI for years, and "auto" permission mode in the claude-agent-sdk-typescript workflows sounds like every tool call gets approved automatically. Is that what happens?**

No. According to the CLAUDE.md of anthropics/claude-agent-sdk-typescript, when a step passes `--permission-mode auto` in `claude_args`, a tool call that needs permission and that the allowed tools do not cover runs only if Claude Code's safety review passes it. The file pairs the flag with two further instructions: allow only the tools the job needs, and keep any `--disallowedTools` list a step has. It also says to use `claude-opus-4-6` or a newer model, because on an older one Claude Code falls back to its default permission mode.